More reliable tool calls in production, closer adherence to briefs and a lead on complex creative tasks in its evaluations were the results that led the AI creative platform Magnific to change its default model. The decision took effect in July 2026 and applied to enterprise users of Magnific's main agents. The model it selected as that default was Claude Opus.